A Claude model can be deprecated before its retirement day is known. That is the case for `claude-mythos-preview`, the ID of Claude Mythos Preview, which comes without an alias. On the Claude API and the platforms sharing its schedule (Claude Platform on AWS, Microsoft Foundry and Anthropic-managed Claude Models on Google Cloud), the date is still to be announced. Amazon Bedrock and Google-managed Claude Models on Google Cloud decide their own timing.